`/claude-api build-eval` measures the eval's size before asking how to commit it. It counts files and bytes under `.claude/hillclimb/<flow>/` twice, once with the `traces/` transcripts and once without them, and adds the runner and input files wherever they live. The options then quote real figures, "N files, ~X MB" for the eval alone and "M files, ~Y MB" with transcripts, so the user decides from actual sizes.